**Eleven tools for working with Slack from Claude**

Eleven named tools cover what Claude can do in Slack through one marketplace integration. One sends messages: `slack_send_message`. Four have "search" in their names: `slack_search_public_and_private`, `slack_search_users`, `slack_search_channels` and `slack_search_public`. Three deal with canvases: `slack_create_canvas`, `slack_update_canvas` and `slack_read_canvas`. The remaining three read other content: `slack_read_channel`, `slack_read_thread` and `slack_read_user_profile`. Together these 11 make up the tool list of the Slack connector for Claude, as published in the Claude marketplace on claude.com.